**Keeping wanted files away from a folder that gets cleared**

Files a user will want to keep are at risk if they sit in a location that may be wiped. On November 13, 2026, release 2.1.325 of Claude Code updated Claude's instructions to leave such files out of one place in particular, namely its temporary scratchpad folder, whose contents can be cleared.